# Design note: scope limits for EFS on Amazon Bedrock

Three limits shape any design that relies on Enterprise Frontier Safeguards (EFS) on Amazon Bedrock, and one further question decides which instructions apply. Two of the limits involve a Business Associate Agreement (BAA), and they work differently depending on who the agreement is with.

| Agreement | Effect on EFS on Amazon Bedrock |
| --- | --- |
| BAA with the cloud provider | Does not lift the rule against using EFS for traffic that includes protected health information (PHI) |
| BAA with Anthropic | EFS is not currently available to the organization on this platform |

**Limit on the traffic.** EFS must not be used for traffic that includes PHI. The rule concerns what the traffic contains, and a BAA with the cloud provider does not create an exception to it.

**Limit on the organization.** A company that has a BAA with Anthropic can't currently get EFS on Bedrock. This condition depends on the company's agreement with Anthropic, so it belongs at the start of the design work.

**Limit on what can be taken as fixed.** EFS on Bedrock is in beta. While the beta lasts, some controls and the data retention on Bedrock can differ from the descriptions in Anthropic's EFS guide. A design that depends on a particular control or retention behavior should get the details from AWS.

**Which instructions apply.** Using EFS on Bedrock and offering it to one's own customers are documented separately. A design of the second kind follows the guide titled "Offer Enterprise Frontier Safeguards on Amazon Bedrock" in place of the setup page for using EFS.